# Config review: locks without allowlists in a Claude apps gateway settings file

A colleague submits this Claude Code managed settings file, intended to constrain parent settings (settings passed by the application that launches Claude Code):

```json
{
  "forceLoginMethod": "gateway",
  "forceLoginGatewayUrl": "https://claude-gateway.internal.example.com",
  "parentSettingsBehavior": "merge",
  "allowManagedPermissionRulesOnly": true,
  "allowManagedMcpServersOnly": true,
  "allowManagedHooksOnly": true,
  "sandbox": {
    "network": { "allowManagedDomainsOnly": true },
    "filesystem": {
      "allowManagedReadPathsOnly": true,
      "allowRead": ["~/projects"]
    }
  }
}
```

All five `allowManaged*Only` locks are present, but three things need changing.

1. **Network.** No `allowedDomains` accompanies the lock. With an empty managed domain list, every sandboxed outbound connection is blocked.
2. **MCP.** There is no `allowedMcpServers`. The lock blocks servers only when a managed source or the parent settings provide that list.
3. **Reads.** `allowRead` doesn't limit reads to `~/projects`. Its entries re-allow paths that something else denies, such as a managed `denyRead` or the list of credentials hidden by default. Add a `denyRead` so the entry carves an exception out of it.

The corrected file:

```json
{
  "forceLoginMethod": "gateway",
  "forceLoginGatewayUrl": "https://claude-gateway.internal.example.com",
  "parentSettingsBehavior": "merge",
  "allowManagedPermissionRulesOnly": true,
  "allowManagedMcpServersOnly": true,
  "allowManagedHooksOnly": true,
  "allowedMcpServers": [{ "serverUrl": "https://mcp.internal.example.com/*" }],
  "sandbox": {
    "network": {
      "allowManagedDomainsOnly": true,
      "allowedDomains": ["github.com", "*.npmjs.org"]
    },
    "filesystem": {
      "allowManagedReadPathsOnly": true,
      "denyRead": ["~/"],
      "allowRead": ["~/projects"]
    }
  }
}
```

Here `denyRead` covers the home directory and `allowRead` reopens `~/projects` inside it.